**Q: New to analytics tools here. What does ThoughtSpot's platform do, and does it have anything to do with Claude?**

ThoughtSpot offers an agentic analytics platform that, as Anthropic's September 23, 2026 article on Claude Marketplace describes it, delivers decision-ready insights to business users. Those insights are grounded in the company's semantic and context layer, with the aim of giving trusted answers through deterministic and verifiable queries. The link to Claude is direct: Francois Lopitaux, SVP Product Management at ThoughtSpot, said, "Our Agentic Analytics platform runs on Claude." He gave that as the reason buying Snowflake's inference API through Claude Marketplace was the natural path for ThoughtSpot.